To give Claude a database tool when a connection opens and withdraw it when the connection drops, a Go program using the Anthropic SDK's tool runner calls the runner's add and remove methods inside its message loop:

```go
for message, err := range runner.All(ctx) {
	// ...
	if db.JustConnected() {
		runner.AddTools(dbQueryTool)
	}
	if db.JustDisconnected() {
		runner.RemoveToolsByNames("db_query")
	}
}
```

These calls, like `RemoveTools` and `AddToolParams`, require a beta that the developer opts into, because the runner will not supply it. That beta is `inline-tools-2026-09-15`, and it goes in the `BetaMessageNewParams` passed at creation:

```go
Betas: []anthropic.AnthropicBeta{anthropic.AnthropicBetaInlineTools2026_09_15},
```